**Retrieving per-user Claude Code costs over an API**

An administrator who needs each user's Claude Code usage and cost figures in a script or report can retrieve them over an API. The right API depends on how the organization is set up. A Claude Console organization calls the Claude Code Analytics API, while an organization on Claude Enterprise gets its per-user data from the Enterprise Analytics API.